For a regulated company to trust its agents, Anthropic's case study says, the agents have to be kept apart. One firm does this by giving every agent a separate identity, memory, and sealed environment, so that its neo-banking agent and marketing agent are isolated "by architecture, not by promise," as CEO Yoni Assia put it. The firm is etoro, where over 20 agents built on Claude Code work alongside architects, IT operations, DevOps, banking, finance, and marketing.